Kenji, a C++ developer new to Windows, has to tell whether Zoom's MP4 encoder is currently active on the machine. The Zoom plugin's Windows Meeting SDK example (anthropics/knowledge-work-plugins) looks for `zTscoder.exe` with a helper named `IsProcessRunning`.

```cpp
#include <windows.h>
#include <tlhelp32.h>

bool IsProcessRunning(const std::wstring& processName) {
    PROCESSENTRY32 entry;
    entry.dwSize = sizeof(entry);

    HANDLE snapshot = CreateToolhelp32Snapshot(TH32CS_SNAPPROCESS, 0);
    if (snapshot == INVALID_HANDLE_VALUE) return false;

    if (!Process32First(snapshot, &entry)) {
        CloseHandle(snapshot);
        return false;
    }

    do {
        if (std::wstring(entry.szExeFile) == processName) {
            CloseHandle(snapshot);
            return true;
        }
    } while (Process32Next(snapshot, &entry));

    CloseHandle(snapshot);
    return false;
}
```

The helper sets `dwSize` on a `PROCESSENTRY32` and takes a snapshot of processes with `CreateToolhelp32Snapshot`. It then walks the list with `Process32First` and `Process32Next`, comparing each `szExeFile` with the requested name. A valid snapshot is released with `CloseHandle` on every exit path.